**Reaching an internal dashboard with a Google key file**

An analytics lead wants Claude Code sessions to call a dashboard that sits behind Google's Identity-Aware Proxy (IAP). She has a downloaded service account key file and runs the self-hosted Agent Proxy.

A secret reference suits this: the credential on claude.ai holds `secret:<id>`, and the id names an entry in the proxy's secrets file. She stores the key file as JSON or base64 on one line.

The entry's `allowed_hosts` must list `oauth2.googleapis.com` along with the hosts the tokens go to. For hosts behind IAP, the proxy creates ID tokens from the key.

```yaml
dashboard-sa-key:
  material: file:/etc/agent-proxy/secrets/dashboard-sa-key
  allowed_hosts: [oauth2.googleapis.com, dashboard.example.com]
```

Anthropic's hosts stay out of that list, or an ID token the proxy creates can reach Anthropic.